**Where does the car-wash report request go?**

For a car-wash chain, a Python developer has set up an agent and created a session in Claude Managed Agents (beta). Neither call included the actual instruction, "summarize last week's sales by location", and the developer is looking for the equivalent of the Messages API's `messages` parameter.

Tasks reach a session as events. Open the session's event stream in a `with` block, send a `user.message` event from inside that block, and read events until the agent is done:

```python
task = "Summarize last week's sales by location."

with client.beta.sessions.events.stream(session.id) as stream:
    client.beta.sessions.events.send(
        session.id,
        events=[{"type": "user.message", "content": [{"type": "text", "text": task}]}],
    )
    for event in stream:
        if event.type == "session.status_idle":
            break
```

The instruction travels as a `text` block in the event's `content` list. `session.status_idle` tells the client that the agent has nothing more to do.